When an alert fires, an agent can look into the problem and prepare a fix or PR without going further until a person approves. That halt for sign-off is part of the first build of one Claude Managed Agents pattern. Growth steps include `always_ask` gates, custom tools that reach the founder's backend, and a connection to their alerting webhook. Anthropic's launch-your-agent skill lists the pattern in its examples bank as "Ops responder with approval", based on the `sre_incident_responder` cookbook.